**Briefing: guiding a user through setup of the knowledge-wiki quickstart**

*Subject.* The knowledge-wiki quickstart lives at `managed-agents/knowledge-wiki` in the anthropics/claude-quickstarts repository. Built on Claude Managed Agents, it uses one dynamic workflow run to turn a real M&A data room into a knowledge wiki, which is a versioned memory store, and afterwards asks questions of that wiki.

*Instruction for Claude.* The directory has a CLAUDE.md file with agent guidance. When a user asks to be walked through setting the quickstart up, that file directs Claude to read `skill.md`, located in the same directory, and to follow it step by step.

*What is ruled out.* Improvising the setup is not allowed. The CLAUDE.md puts it this way: "Do not improvise the setup — the SDK version, the SEC user-agent, and the fetch order all matter." Those three details are the stated reason for keeping to the steps in `skill.md` instead of working out a setup from scratch.

*Where the quickstart's work is defined.* The notebook `distill_documents_into_knowledge_wiki.ipynb` is the source of truth for the quickstart, and changes to it are made by editing the notebook directly. `skill.md` covers getting set up, while the notebook is the file that is edited when the quickstart changes.